**How do I see when the ZDR override on a workspace was flipped?**

Query `GET /v1/compliance/activities` in the Claude Compliance API for two activity types. `platform_workspace_inference_data_retention_enabled` is logged when the zero data retention (ZDR) override is enabled for a workspace, and `platform_workspace_inference_data_retention_disabled` is logged when it is disabled. Read the names carefully: "enabled" and "disabled" refer to the zero data retention override.

Both events carry `workspace_id` and an optional `previous_value`, a boolean that can also be null. On the disabled event, `previous_value` is described as the override's state immediately before the change. You can pass both types in `activity_types[]` to get one history of the setting.